**Telling Claude what each MCP tool argument means**

A parameter name such as `old_str` says little about the value that belongs in it. A short explanation per parameter helps Claude understand tool usage, for example by stating that the text must match exactly. In version 1 of the MCP Python SDK, that explanation goes in the tool function's parameter list:

```python
old_str: str = Field(description="The text to replace. Must match exactly, including white space."),
new_str: str = Field(description="The new text to insert in place of the old text.")
```

The helper used here is pydantic's `Field`, imported with `from pydantic import Field`.